**`strict` in two places, with two outcomes**

`strict` appears in two parts of an OpenAI-style request, and Claude's OpenAI SDK compatibility layer treats them differently. In `response_format` it is mandatory: the layer accepts only `json_schema` with `strict: true`, and answers `json_object` or `text` with a 400 error. In function calling it is ignored, so nothing guarantees that tool use JSON follows the supplied schema. Structured outputs in the native Claude API provide schema enforcement for tools.